**Q: Once we enforce Bash sandboxing through managed settings, everything Claude Code runs is contained, right? I'd like to list it as our security boundary.**

No, don't describe it that way. Bash sandboxing in Claude Code isn't a security boundary, even when your organization requires it through a managed policy. It has the operating system limit where Claude's shell commands can write and which hosts they can reach, but it has gaps you should plan around:

- Some tools and commands still run unsandboxed under your policy.
- Developers can take more commands out of the sandbox by using the `excludedCommands` key.

So a managed sandboxing policy doesn't guarantee that every tool or command in a Claude Code session runs inside the sandbox.